Customers of a flat-pack furniture brand chat with an assembly helper while they build. Some rules apply from the first message, such as naming parts by their letter. Others turn up halfway through, such as news that a screw bag was mislabeled. The developer wonders where each kind belongs.

The Claude API has two places for system-level instructions. Standing rules go in the top-level `system` parameter of `client.messages.create` in the TypeScript SDK. Operator instructions that arrive later go in a `{role: "system", ...}` entry appended to `messages`, which works only on models that support mid-conversation system messages.

```typescript
system: "Name every part by its letter.",
messages: [
  ...history,
  { role: "user", content: userMessage },
  { role: "system", content: "Bag C is mislabeled as bag D in this batch." },
],
```

The appended entry must follow a user message, or an `assistant` message ending in server-tool use. It must be last or be followed by an `assistant` turn, and it can never be `messages[0]`.